An auditor reviewing a fund needs to confirm that when tokens were sold, the oldest purchases really were used up first, as the fund's stated method requires. The matching TRES Finance export is the Cost Breakdown report (COST_BREAKDOWN_RAW_TRANSACTIONS). In the TRES Finance plugin for Claude Code, the tres-report-analyzer skill's playbook tells Claude to run every Transaction Ledger check on the raw_data tab and then four more. Claude counts disposal transactions that carry lot detail. It verifies that lot ordering matches the declared method; under FIFO, the oldest lots are consumed first. It looks for disposals with missing lot data. Finally it counts cross-wallet lot consumption, meaning disposals that used lots acquired in a different wallet. The ordering check is the one that answers the auditor's question.